`Enable Claude Tag` is the switch at the top of the Claude Tag admin page; on the earlier admin page it is labeled `Enable Claude Tag for your organization`. Claude Tag is Claude working in a team's Slack. Turning this switch off is an enforced control that stops everything, direct messages included. It is a different switch from `Enable Claude Tag in Slack` on the Slack page.